A general counsel hears that the business is exploring hiring in a new country and assumes someone on the team is already tracking it. He asks for a status refresh, but nobody ever set the project up.

The `expansion-update` skill, part of the employment-legal plugin in Anthropic's claude-for-legal repository, only works on an existing expansion tracker, a file at `~/.claude/plugins/config/claude-for-legal/employment-legal/expansion-[slug].yaml`. When that file doesn't exist for the country, the skill tells Claude to respond:

"No expansion tracker found for [country]. Run `/employment-legal:expansion-kickoff [country]` to start one."

The fix is to start a tracker with the kickoff command, putting the country's name in place of the bracketed word:

```
/employment-legal:expansion-kickoff [country]
```

Once a tracker exists, `/employment-legal:expansion-update` with that country can update it in later sessions.